The proposal-builder skill in Anthropic's small-business plugin tells Claude to record what happened after a proposal is sent: won, lost or no response, along with the final price and the reason if it is known. Won proposals become comparables for pricing future jobs, and lost ones help sharpen the next quote. According to the skill, nothing else in the plugin captures this information, and owners almost never track it themselves.